**`results_url` and `ended_at` before a batch ends**

`results_url` and `ended_at` are fields on a Message Batches API batch object that give the address of the results and the time processing finished. In the Claude Cookbook tutorial published October 8, 2024, which uses the Anthropic Python SDK's beta namespace, both are `None` while `processing_status` is `'in_progress'`. They receive values once the status becomes `'ended'`. The abbreviated output below shows a batch still in progress.

```
BetaMessageBatch(id='msgbatch_011FAkvqkL8pEskdyS3xdmNW', ..., ended_at=None, ..., processing_status='in_progress', ..., results_url=None, type='message_batch')
```